**How to build a math exit ticket under the `k12-lesson-plan-creation` skill**

The `k12-lesson-plan-creation` skill, from Anthropic's k12-teacher-skills repository, gives Claude these steps for the exit ticket, the item that forms the last phase of a math plan's Lesson Sequence.

1. **Start from the hardest case.** Before the practice problems are written, the standard's structural cases are enumerated from baseline to hardest. The exit ticket is the structurally hardest one, never a mid-difficulty stand-in. For K–2, that means a start-unknown or change-unknown problem.

2. **Run the misconception test.** Picture a student who holds the lesson's primary anticipated misconception. That student must get the exit ticket wrong. If the student would get it right, the item is an affirming instance and has to be swapped for a discriminating one. A lesson that distinguishes X from not-X exits on the not-X case, and a lesson that fixes a placement habit exits where the habit produces a wrong answer.

3. **Name the case.** Record it in `shared.exit_ticket.teacher`, the teacher-facing part of the exit ticket's entry in `lesson.json`.

4. **Work the problem.** Confirm that the stated answer is the one the problem actually produces, and that the operation count matches the standard: a one-step-equation lesson exits on a one-step equation. Every other answer key gets the same check.

5. **Write the sort criteria.** Responses fall into three buckets: *Got it*, *Almost there* and *Needs re-teaching*. Each needs explicit criteria for what a response in it contains, such as "Got it: correct equation with the unknown where it lives in the story". All three criteria appear in the lesson plan and are never cut down to labels. They go in a `cards` block, placed after the exit ticket has been pulled in.